**Q: I set up an `apiKeyHelper` in Claude Code, but I don't know if our gateway expects a bearer token or an API key header. Do I have to tell Claude Code which one to use?**

No choice is needed. An `apiKeyHelper` is a command Claude Code runs to get the credential for your LLM gateway, the proxy that sits between Claude Code and the model provider. Whatever the helper prints is sent in two headers: `Authorization` and `x-api-key`. A gateway that reads either of them receives the credential.

If your gateway wants a short-lived token in some other, extra header, that is handled by a different settings key, `customHeadersHelper`.